Three separate URLs are sketched on the whiteboard of a team building a freight-quote assistant: one for chatting with the agent, one for returning results from their rate calculator, and one for approving actions. They are writing a thin raw HTTP client for Claude Managed Agents.

One URL covers all three. In Managed Agents (beta header `anthropic-beta: managed-agents-2026-04-01`), `POST /v1/sessions/$SESSION_ID/events` accepts a body with an `events` array, and each event's `type` says what the client is sending:

- `user.message` carries an instruction to the agent.
- `user.custom_tool_result` returns the output of a custom tool, meaning a tool that the client runs itself.
- `user.tool_confirmation` answers a paused tool call with `allow` or `deny`.

The team can write a single sending function that takes an event object and wraps it like this:

```json
{
  "events": [
    {
      "type": "user.message",
      "content": [{ "type": "text", "text": "Quote two pallets from Leeds to Lyon" }]
    }
  ]
}
```